Each request resets adaptive thinking, the Claude Platform feature in which Claude decides whether and how long to reason. Inside a tool loop, thinking can appear ahead of the first tool call, follow any tool result, or never appear. Because of this, application code must work correctly with responses that include thinking blocks and with responses that have none.